**I sent the summary block back precisely as Claude returned it, and the API acts like `compaction` is an unknown block type. Is the feature unsupported for follow-up turns?**

It's supported; that request is missing its beta header. On-demand compaction on the Claude API needs `compact-2026-09-04` on the request that creates the summary and on every later request whose `messages` include the block. The symptom depends on where the header is absent:

- On the compaction request, the 400 spells it out: `requires anthropic-beta: compact-2026-09-04`.
- On a later request, you get a 400 validation error listing expected content block types without `compaction`, and the header is never mentioned.

In Python, pass `betas=["compact-2026-09-04"]` to each `client.beta.messages.create` call that carries the block.